Halfway through a study, a university researcher finds that the two models she has been testing no longer respond. Her earlier results came from Claude Sonnet 4 and Claude Opus 4, and she wants to finish the remaining trials on the same models so that the numbers are comparable. Is there any way to keep using them?

Anthropic's notice of June 15, 2026 said that Claude Sonnet 4 (`claude-sonnet-4-20250514`) and Claude Opus 4 (`claude-opus-4-20250514`) were retired and that all requests to them on the Claude API return an error. It recommended Claude Sonnet 4.6 and Claude Opus 4.8, but newer models would not match her earlier trials.

The same notice named a route for her case: researchers can ask for continued access through the External Researcher Access Program. Her next step is to make that request through the program for the two retired models.